**Acting on reviewer feedback in Google Docs with Claude**

To get a reviewer's comment addressed, copy its text into the sidebar chat, because Claude has no way to read, answer, or resolve Google Docs comments. Existing suggestions are likewise yours to accept or reject. Expect Claude's own changes to go straight into the document as direct edits. If you want to see each one beforehand, select "Ask before edits" in the mode selector at the bottom of the sidebar in Claude for Google Workspace (beta).